**Q: Our company has Claude Enterprise, and I'm building on Claude Platform. Can I treat MCP tunnels as one thing with one set of instructions?**

Treat them separately. On Claude Platform, MCP tunnels are in research preview, and developers have to request access before trying them. The request form is at https://claude.com/form/mcp-tunnels. That preview status applies to the Kubernetes install with Anthropic's Helm chart, so submit the form before you plan a deployment.

MCP tunnels in Claude Enterprise are documented on their own, under the title "MCP tunnels in Claude Enterprise". Read that guide for the Enterprise product, and follow the Claude Platform instructions, such as the Helm install, for tunnels on Claude Platform.